**Briefing: contractor use of AI in `ip-clause-review`**

Anthropic's `ip-clause-review` skill, in the `ip-legal` plugin of the claude-for-legal repository, adds two AI-related checks to its review of IP assignments. One concerns copyright and the other concerns patents.

**Copyright.** The skill says that *Thaler v. Perlmutter* and the Copyright Office's 2023 AI registration guidance suggest that AI-generated works without any human authorship may not be copyrightable. It cautions that the boundaries remain unclear and the area is evolving. An assignment clause can only convey rights that exist, so if a contractor uses AI for substantial portions of the deliverables, the copyright status of those portions is uncertain.

Claude is told to look for three protections: an obligation to disclose AI use, a representation about the role of AI in the deliverables, and a mechanism to identify which portions are AI-assisted and which are human-authored. If they are absent and AI-assisted creation is foreseeable, as in consulting, development, content creation or design, the issue is rated 🟠 High. The recommended fix is an AI-use representation plus a disclosure obligation, and the finding carries this tag:

`[review — copyright status of AI-generated works is an evolving area; verify against current Copyright Office guidance and case law]`

**Patents.** According to the skill, a patent filed with incorrect inventorship is unenforceable, and inventorship is unsettled when a consultant's AI tools contribute to an inventive concept. Where an agreement has patent assignment provisions covering potentially patentable work product, the skill checks for an AI-use representation, a process for determining inventorship where AI contributed, and a disclosure obligation about AI use in the inventive process. If these are absent, it flags the point and recommends adding an AI-use representation and an inventorship protocol.